**Switching to a host list drops the blocked ranges**

Moving a self-hosted Claude Managed Agents (beta) sandbox from open internet access to a list of hosts changes what protects your private addresses. By default, the `cma-sandboxes` Helm chart permits public IPv4 traffic while blocking the cloud metadata server, private address ranges, and entries in `egress.clusterCIDRs`. The host-list alternative permits just port 443 on named hosts, keeps no blocked ranges, and accepts whichever address a name resolves to, so untrusted DNS is a risk. That alternative is the `fqdnGke` mode, available on GKE with Dataplane V2.